Where does `/mcp` go? A ferry operator's timetable server answers at `http://timetable-mcp.example.corp:8080/mcp`, and the developer has pasted that whole address into the configuration of the company's Claude Enterprise MCP (Model Context Protocol) tunnel.

The address has to be split. A route, which maps a name to an internal server, accepts an internal URL only in the form `scheme://host:port`, with no path:

```yaml
timetable: http://timetable-mcp.example.corp:8080
```

The path moves to the URL of the custom connector in claude.ai. That URL is built from three parts in order: the route name, the tunnel domain, and the server's path. The tunnel domain appears on the tunnel's page. If that page shows `abc123.tunnel.anthropic.com`, the connector URL for the timetable server is:

```
https://timetable.abc123.tunnel.anthropic.com/mcp
```